Tomás, a tech lead, runs deep cloud reviews on his team's GitHub pull requests and always wants the results on the PR where the author can read them. Each time he launches one, he picks that option by hand.

Claude Code's `/code-review` command has a `--post` flag for this. On an `ultra` review, the deeper review that runs in the cloud, of a `github.com` pull request, `--post` preselects posting the finished findings to the PR in the launch dialog. For pull request 1234, Tomás types the effort argument, the flag and then the target:

```text
/code-review ultra --post 1234
```

The launch dialog then opens with posting already selected. The flag requires Claude Code v2.1.227 or later. For a review that runs locally in his own session, the flag that posts findings on a GitHub pull request as inline comments is `--comment`.